**Edits to earlier content that returned 400**

Removing a text block from an earlier user turn drew a 400 error from the Claude API when Anthropic tried it in November 2026, in a conversation that had never been compacted. A reworded system prompt failed the same way, as did one extra entry in `tools`. Both models tested, Claude Fable 5.2 and Claude Opus 5.5, ran with adaptive thinking. These rejections occurred under a specific setting for prefix checks on thinking blocks: `prefix_mismatch_behavior` with the value `"error"`.